# Which steps apply? Moving to Claude Opus 5.6 from a recent model

Teams leaving Claude Opus 5.5, Claude Sonnet 5.5, or Claude Sonnet 5.6 for Claude Opus 5.6 have overlapping but different work. The table covers selected migration steps for Messages API code, and "No" means the step isn't listed for that starting model.

| Step | Opus 5.5 | Sonnet 5.5 | Sonnet 5.6 |
|---|---|---|---|
| Meet the data retention requirement, if you have zero data retention (ZDR) or use a cloud platform | Yes | Yes | Yes |
| Replace a Sonnet model named as an advisor or fallback | No | Yes | Yes |
| Swap `computer_20251124` for the toolset on Amazon Bedrock | Yes | Yes | No |
| Cap each batch request at 128,000 output tokens | Yes | Yes | No |
| Set the effort level explicitly | No | Yes | No |
| Check requests that ask for fast mode | Yes | No | No |

If you start from a different model, the same topics resolve as follows:

- **Data retention:** The step is identical for every starting model.
- **Advisor tool:** From Claude Opus 4.8, 4.7, 4.6, or Claude Sonnet 5, choose a supported advisor and expect encrypted advice.
- **Computer use:** From Claude Opus 5, 4.8, 4.7, 4.6, 4.5, 4.1, or Claude Sonnet 5, adopt the toolset and revise the agent loop.
- **Batch cap:** The 128,000 limit also applies from Claude Opus 5, 4.8, 4.7, 4.6, and Claude Sonnet 5.
- **Explicit effort:** Set it from Claude Opus 5, 4.8, 4.7, 4.6, 4.5, and Claude Sonnet 5.
- **Fast mode:** Claude Opus 5 and 4.6 need the check too.